**New to the preserved-thinking probe for the Claude API. I ran it with `--json probe.json`. What do the summary fields mean?**

`drop_block_probe.py` replays captured conversations in `drop_block` mode, where the API drops `thinking` blocks whose earlier conversation was edited (on preserved-thinking models such as Claude Fable 5.1). For each conversation the summary gives three things. `first_break_turn` is the turn where the first break appeared. `distinct_dropped_blocks` is how many turns of reasoning the conversation lost. The summary also lists the patterns seen. The probe identifies each dropped block by its signature (a `redacted_thinking` block by its `data`), so a block that moves after truncation or compaction is counted once. It still keeps the path in the record.